# Where mailbox content goes in Claude for Outlook

Claude for Outlook is an add-in that brings Claude into an Outlook inbox and calendar. It is generally available on Pro, Max, Team, and Enterprise plans, and also through third-party platforms. The destination of the email that Claude reads depends on which of two connection types the add-in uses.

**Direct connection to Anthropic.** Mailbox content that Claude reads becomes part of the prompt sent to `api.anthropic.com`, and standard API retention applies. For a user signed in with a Claude account, the add-in sends whole conversations to Anthropic, including what Claude read from the mailbox and calendar and any files the user attached. Clearing chat history in the add-in removes only the copy in the browser. The messages and attached files that Anthropic keeps are not deleted by that action.

On Anthropic's backend, inputs and outputs are deleted within 30 days of receipt or generation, except as described in the privacy article "How long do you store my organization's data?". Custom data retention settings that an organization may have configured are not inherited by Claude for Outlook.

**Connection through a third-party platform.** The prompt goes only to the inference endpoint that was configured, such as Amazon Bedrock, Vertex AI, Microsoft Foundry, or an LLM gateway. These endpoints differ in one respect:

- With Amazon Bedrock, Vertex AI, or a gateway that routes to them, no mailbox content reaches Anthropic.
- With Microsoft Foundry, Anthropic operates the Claude models and processes prompts as an independent processor for Microsoft.

Under either connection type, the add-in keeps no server-side copy or index of the mailbox.